When Claude writes an internal company message that is neither a 3P update, a newsletter nor an FAQ, it is instructed to lead with the most important information and to keep the text clear and concise. The writing should also be in active voice, carry relevant links and references, and match the way the company communicates. Anthropic sets out these five general principles in its internal-comms skill in the anthropics/skills repository on GitHub, in the guide named `general-comms.md`.